A release manager finds that AI agents finish features quickly, and the work then waits while people coordinate the steps to ship it. She wants to know why faster building has not brought faster delivery. Datadog hit this with Helix, its Kafka-comparable streaming service built mostly by Claude Code.

Sesh Nalla, VP of engineering, said in a July 21, 2026 claude.com article that the bottleneck moved again. Agents could build large parts of the system, "but then humans still have to coordinate to ship the work to production through tools and mechanisms built for humans."

Datadog therefore needed a way for agents to build their own tools in a verified, policy-driven runtime environment. That runtime was Temper: agents write specifications, and Temper's kernel verifies each one and deploys the system it describes.